**Q: After I run `/reload-plugins` in Claude Code, how can I tell whether everything loaded properly?**

Read the single summary line that Claude Code prints once it has reloaded every active plugin. It has this form, with a count in place of each `N`:

```text
Reloaded: N plugins · N skills · N agents · N hooks · N plugin MCP servers · N plugin LSP servers
```

If any plugin failed, the summary adds `N errors during load. Run /plugin for details.`

The plugin MCP server count is omitted in a session without an interactive terminal, such as the desktop app, the Agent SDK, or non-interactive mode with `-p`. A missing MCP count in one of those sessions is therefore normal. Those sessions support the command from v2.1.260.